A museum's exhibitions manager, Hélène, has two places where she could let Claude speak up on its own. One is the general staff channel, with birthday wishes, parking notices and the odd work question. The other is a channel used only for arranging object loans from other museums. She isn't sure where to begin.

The loans channel is the better fit. In Claude Tag, untagged replies are answers that Claude posts without anyone @-mentioning it, and a focused channel is what makes them useful. When a channel is about a single job, Claude can tell which messages are its work and which it should leave alone.

Hélène keeps the loans channel to that one kind of work, with the tools that suit it, and turns automatic replies on there. Claude then weighs each message in that channel and decides whether to respond.